# Design note: adding Claude Platform on AWS as a second platform

**Context.** A service calls the first-party Claude API through a direct Anthropic account and runs inside an AWS VPC (virtual private cloud). The proposal adds Claude Platform on AWS, which Anthropic operates and customers access through an AWS account, as a failover target.

**Capacity.** Running a workload on several platforms and failing over between them is allowed. Claude Platform on AWS draws on its own capacity pool, shared with neither the first-party Claude API nor Amazon Bedrock.

**Billing and administration.** Anthropic bills the direct account, while usage on Claude Platform on AWS is billed through AWS Marketplace. The new platform is managed in the AWS Console and the Claude Console (`platform.claude.com`, entered by way of the AWS Console). A Claude Enterprise plan procured through AWS Marketplace would not serve as a failover target: it is a claude.ai chat plan, managed at claude.ai, and not an API platform.

**Networking.** AWS PrivateLink is supported, so the VPC can connect to the Claude Platform on AWS endpoint that way.

**Retention.** Both platforms follow one data retention policy. Zero Data Retention (ZDR) on Claude Platform on AWS is enabled on request through the Anthropic account representative. Covered Models, Claude Opus 5.6 among them, require 30-day retention unless the organization qualifies to use them under ZDR.

**Where processing happens.** Anthropic handles requests, inference and storage of workspace content (prompts, outputs, files, Skills, batches and similar) on AWS infrastructure. Workspaces created before September 18, 2026, 00:00 UTC are the exception, as Anthropic might do that work outside AWS. Regardless of creation date, subservices might change without notice.